LLM bootstrapping of the semantic layer was an idea Anthropic's data team tried that didn't work. The semantic layer is the set of compiled metric and dimension definitions its analytics agents use, and the attempt had an LLM auto-generate metric definitions from raw tables and query logs. The definitions looked plausible but encoded the very ambiguities the team wanted to eliminate. On the team's evals the result was net-negative versus a smaller, human-curated layer. In its June 3, 2026 article, the team therefore recommends generating the documentation with Claude but having a human own the definition.